Tracking the dollar cost of every turn on the Claude API takes four token counts: input, output, cache writes and cache reads. Take each count times its price per million tokens, divide by 1,000,000, and sum the results. All four counts arrive in the response's `usage` block, read here with the Anthropic Python SDK:

```python
usage.input_tokens
usage.output_tokens
usage.cache_creation_input_tokens  # cache writes
usage.cache_read_input_tokens      # cache reads
```